**The Engineering plugin is optional for postmortems**

The Engineering plugin gives Claude Cowork the `/incident-response` skill, but drafting an incident postmortem does not depend on it. Where an admin manages plugins and has not made Engineering available yet, the user can skip the plugin step entirely. A written prompt asking Claude for the timeline, customer impact, root cause, and action items still works with no plugin installed.